Tool runner tools in the Anthropic SDKs (beta) have a rule for structured results: a JSON object or a number is encoded as a string before it is returned, never handed back raw. The tool runner, which executes tools for Claude, converts a returned string into a single text content block.

```python
return json.dumps({"temperature": "20°C", "condition": "Sunny"})
return str(a + b)
```

```typescript
return JSON.stringify({ temperature: "20°C", condition: "Sunny" });
return String(input.a + input.b);
```